The rollout finished, and a contractor for a furniture-design studio is writing handover notes before leaving. Claude Enterprise now reaches the studio's materials-library MCP server through software in its Kubernetes cluster. The contractor has saved the settings file and wonders whether anything else belongs with it.

Two more values do. After deploying the MCP tunnel chart, write down the chart version and the chart digest, and keep them beside `values.yaml`. Every later change to the install needs them. They are the two placeholders in the chart reference that Helm commands use:

```text
oci://us-docker.pkg.dev/anthropic-public-registry/charts/tunnel:<chart-version>@<chart-digest>
```

The studio's next engineer then finds the values file, the version and the verified digest in one place when the deployment needs adjusting.